**`budget_tokens` on Claude Haiku 4.5 and Claude Opus 4.5**

`budget_tokens` is the field inside a Claude API request's `thinking` object that fixes the budget for extended thinking. On Claude Haiku 4.5 and Claude Opus 4.5 it should be left in place, because extended thinking is the sole thinking mode those models offer. The moment to delete it arrives when the application switches to a model that has adaptive thinking, where `output_config.effort` sets depth instead. One of the two models has a further caveat: Claude Opus 4.5 is deprecated.